# Troubleshooting: Claude Tag says "These settings aren't applied"

**Symptom.** In the admin settings for Claude Tag (Claude in Slack) on the Team plan, a workspace's or channel's page shows a notice that its settings aren't applied.

**Is anything lost?** No. Whatever you set on that page is kept. The wording of the notice identifies the cause.

**Notice: "These settings aren't applied while Claude Tag is disabled. They're saved and will take effect once it's enabled."**

Turn on **Respond in channels** on the **Slack** page, found at **Claude's access > Channels > Slack**. Once that switch is on, everything configured on the **Slack** page and on each workspace's and channel's page, such as bundles and custom instructions, takes effect again.

**Notice: "These settings aren't applied while Claude Tag is turned off for this workspace or channel; the org-wide Enable Claude Tag setting doesn't override that. They're saved and will take effect once it's turned back on."**

The workspace was turned off on its own. On a channel's page, the workspace in question is the one the channel belongs to. **Respond in channels** doesn't override this state: after you turn the switch on, such a workspace stays off and so do its channels. As long as your organization has the single switch, the admin page offers no control for that workspace setting.

**Notice: "These settings aren't applied while Claude Tag setup is incomplete for this workspace or channel."**

Setup for the workspace was never finished. Select the **Resume** *workspace* **setup** button beside the notice and complete that workspace's setup. If you are looking at a channel's page, the label on the button names the workspace that the channel is in.